Amount fields in the Claude Enterprise Analytics API hold currency values as decimal strings denominated in cents. The value `"41280.000000"` stands for $412.80 USD. Converting to dollars takes two steps: parse the string as a decimal, then divide by 100. In Python, the standard library handles this:

```python
from decimal import Decimal

dollars = Decimal("41280.000000") / 100  # 412.80 USD
```

Avoid binary floating-point parsing when a value might exceed several million dollars.